The `timeout()` method exists at two levels in the Anthropic Rust SDK, which is in beta. On `ClientBuilder` it replaces the default time limit for every request that the client sends to the Claude API. Chained onto a single call before `.await`, it sets the limit for that request only. Both forms take a `Duration`. Without either one, a request times out after 10 minutes.

```rust
// Every request from this client:
let client = ClientBuilder::from_env()
    .timeout(Duration::from_mins(1))
    .build()?;
// One request:
let message = client
    .messages()
    .create(params)
    .timeout(Duration::from_secs(20))
    .await?;
```